Ingrid, an IT administrator, set up an automatic reaction that should fire whenever Claude Code's configuration changes. It works when she edits a file by hand. When she pushes a new policy from the web console, nothing fires, and she suspects a bug.

The behavior is expected. Her automation uses Claude Code's `ConfigChange` hook, which Claude Code runs for direct edits to settings files. Claude Code doesn't run this hook for managed settings, the organization-deployed kind, when they arrive from MDM (device management) or the claude.ai console.

Those managed settings also reach a running session on a schedule rather than on save, so a silent hook says nothing about whether the policy arrived. To see which managed source applies on a machine, Ingrid runs `/status` in Claude Code. The `Setting sources` line shows in parentheses how the managed settings reached that machine.